Claude Opus 4.7 includes two changes that, according to Anthropic, affect how many tokens it uses. The first is an updated tokenizer, the component that splits text into tokens. The second is a tendency to think more at higher effort levels, especially on later turns in longer sessions. Anthropic's April 16, 2026 guidance for Claude Code says that, as a result, replacing Opus 4.6 with Opus 4.7 can take some tuning, and that a few tweaks to prompts and harnesses can make a big difference.